Only certain models are permitted as fallbacks for Claude Opus 5.6, and a Messages API request that names one outside that set can fail with a 400 error. This holds for every starting model in a migration, so changing the model ID to `claude-opus-5-6` should come with a review of the fallback entries. They sit in the `fallbacks` list (beta), called `Fallbacks` in C# and Go.